**Protecting idle sessions' volumes when sandboxes restart**

Idle sessions can lose their `/workspace` files when sandboxes start after a self-hosted Claude Managed Agents database restore. A workspace retention value of `0` prevents this, and it belongs in the files of the release being started, added if no such line exists. Record the usual value first so that it can be put back later. Kubernetes deployments keep it as `dispatcher.retentionDays` in every sandbox values file, while Docker Compose deployments keep it in `.env`:

```
CMA_SANDBOX_WORKSPACE_KEEP=0
```

An exported `CMA_SANDBOX_WORKSPACE_KEEP` wins over `.env`, so record that one and unset it in your working terminal.